**Decision guide: what to do first when maintaining MCP tunnel credentials in Claude Enterprise**

Work through these questions in order before touching a connect token or certificate authority (CA) on an MCP tunnel.

**1. Has a credential leaked?**
If so, stop and respond to the leak. That response comes ahead of all other work, and the priority holds even when the tunnel is a research preview tunnel.

**2. Is this a research preview tunnel?**
Look at the tunnel's page in claude.ai. Any one of these signs identifies a research preview tunnel:

- The page shows a **Beta** badge.
- The page shows a **Beta token**.
- The page has no **Connect tokens** section.

If one applies, read "Upgrading from research preview" before starting on expiry and renewal tasks.

**3. Who will act on the tunnel's page?**
An Owner or Primary Owner opens it from **Organization settings > Tunnels**, at https://claude.ai/admin-settings/tunnels. If you operate the tunnel stack but don't hold one of those roles, arrange for an Owner to take part in the replacement. Each connect token and each CA on the page has a three-dot menu, and **Revoke** is in that menu.

**4. For a routine replacement, is the new credential deployed yet?**
A tunnel can hold several connect tokens and several CAs at once, which lets the old and new credentials overlap.

- *Not yet deployed:* leave the old credential in place and deploy the new one.
- *Deployed:* the Owner can now choose **Revoke** on the old token or CA.